**I'm writing the handler for keyboard actions from the Claude Messages API's `computer` toolset. If the same key needs pressing twenty times, will I see twenty separate tool calls, or can one call cover it?**

One call can cover it. The `key` action's input, `ComputerKeyInput`, has a `text` string for the key or key combination to press and a `repeat` number for how many times to repeat the press. The `repeat` field is optional and nullable, and its default is 1. Its minimum is 1 and its maximum is 100, so a single call cannot ask for zero presses or for more than a hundred. Twenty presses of the Down key are expressed this way:

```json
{ "text": "Down", "repeat": 20 }
```